**Why folders can be unavailable to members in Claude Duet for Mac**

A member of a Team organization, or of an Enterprise organization in the private beta, may find that Claude can't search or read folders in Claude Duet for Mac. One cause is a choice made for a different app. If the organization limits Claude Desktop's folders in Organization settings, Claude Duet doesn't offer folders at all. Folder access on these plans is also covered by the organization's computer use setting, which is off by default, so that setting is a second thing to check.